A flower wholesaler's delivery team scoped its federation rule to a workspace reserved for dispatch tools. The developer expects a newly created tunnel to land there automatically, and has exported only the rule ID, organization ID and identity token.

One variable is missing. In the Docker Compose install of MCP tunnels on Claude Platform (research preview) with programmatic access, the setup component uses the organization's default workspace unless told otherwise. When the Workload Identity Federation rule is scoped to any other workspace, `ANTHROPIC_WORKSPACE_ID` has to be set too:

```bash
export ANTHROPIC_WORKSPACE_ID=wrkspc_...
docker compose run --rm setup
```

The setting also determines placement. With `TUNNEL_ID` left unset, setup creates a tunnel, and it creates it in the workspace it is using, here the dispatch one. A team whose rule is scoped to the default workspace can leave the variable out.